**Glossary: cost terms in the Claude API TypeScript SDK**

These entries apply to `@anthropic-ai/sdk`, where `client` is created with `new Anthropic()`.

**Token counting.** A way to learn the size of a request's input without sending that request. The method is `client.messages.countTokens`. Its purpose is prediction: it supports an estimate of input cost ahead of the real call.

**`input_tokens`.** The property to read on the object that `countTokens` returns. It gives the number of input tokens that the planned request would consume.

```typescript
const countResponse = await client.messages.countTokens({
  model: "claude-opus-5-6",
  messages: messages,
  system: system,
});
console.log(countResponse.input_tokens);
```

**Input price.** The rate charged for input tokens. For `claude-opus-5-6` on the Claude API it is $4 per 1M tokens.

**Per-token multiplier.** The input price expressed for one token, which is the number to multiply a count by. For `claude-opus-5-6` it is `0.000004`, so 250,000 input tokens are estimated at $1.00 and 5,000 tokens at $0.02.

**Prompt caching.** A way to pay less for context that recurs across requests, requested with `cache_control` on `client.messages.create`. Its purpose is reduction, in contrast to token counting, which estimates a cost before the request is made.

**Automatic caching.** The simplest form of prompt caching. The request carries a top-level `cache_control: { type: "ephemeral" }`, and the API caches the last cacheable block.

```typescript
const response = await client.messages.create({
  model: "claude-opus-5-6",
  max_tokens: 16000,
  cache_control: { type: "ephemeral" },
  system: largeDocumentText,
  messages: [{ role: "user", content: "Summarize the key points" }],
});
```